A pub-quiz question generator has a home-made usage alarm that trips early every afternoon. The developer's query takes every row of trace data that has a token count and sums them all.

The query is at fault. With OpenTelemetry tracing for the Claude API, a trace is made of spans, each one step such as a model request, and one request produces several of them. In a Messages tool runner trace, for example, a request has an `anthropic.messages.create` client span from the Anthropic SDK, a server span of the same name from the API, and `anthropic.model_request` spans beneath that. A request's token usage is recorded on several of its spans, so a sum over all spans counts the same tokens repeatedly. The alarm should use a total in which each token is counted only once.